Proposed redlines and a check for consistency with the team's policy come out of a term-by-term comparison between a data processing agreement (DPA) and the team's playbook. One skill serves both the processor side and the controller side, and it detects the direction automatically. Within Anthropic's Claude for Legal repository, the `privacy-legal` plugin provides this through the command `/privacy-legal:dpa-review [file]`, which takes the DPA file as its argument.